`require_host_approval` is a setting of the merchant agent in anthropics/commerce-agents, and it defaults to `True`. With it on, `apply_change`, the tool that performs the platform write, succeeds only for an id found in this session state:

```
MerchantSessionState.approved_change_ids
```

Only host code writes to `approved_change_ids`. An operator who types an approval into the chat sets nothing there, so a chat message cannot release a staged change.